**A 9,000-pixel panorama and the Claude API**

A panorama 9,000 px wide exceeds the Claude API's hard limit of 8,000 px on the longest side, so it is rejected, and requests with many images face a tighter per-image cap. Asking for automatic downsizing does not rescue such an image. For images that are accepted, orientation correction, format conversion and padding (which drops no content) run normally even when resizing is forbidden. All of this holds whether `oversized_image` in the image block's `transformations` field is `"downsize"` or `"error"`.